Changing Zoom scheduler data means inserting, patching or deleting schedules and availability, or patching and deleting scheduled events. Two further APIs, Create shares and Single use link, round out the group. According to the classic OAuth scopes reference in the Zoom plugin's oauth skill, these ten APIs belong equally to `scheduler:write` and `scheduler:write:admin`, each described as "Manage scheduler".